**MCP Inspector behind a TLS reverse proxy. What do I set so the Apps tab works?**

Two environment variables, each holding the public `https://` address at which the browser reaches one of the extra listeners that the MCP Inspector web client uses to render MCP Apps (tools that carry UI):

- `MCP_SANDBOX_FULL_ADDRESS` for the sandbox, which listens on `6275` by default.
- `MCP_APP_ORIGIN_FULL_ADDRESS` for the app origin, `6278` by default, which serves apps whose UI resource declares `_meta.ui.domain`.

Without an override the sandbox URL is plain `http`, and an `https://` Inspector page blocks it as mixed content. Give each listener an origin different from the Inspector UI's: if either value shares an origin with the UI, the Inspector ignores that value and issues a warning.